The Compliance API setting decides whether activity events get recorded for the Anthropic organization that setup creates on Claude Models on Google Cloud (Anthropic managed). Off means no events are recorded, and those missed during that time can't be recovered. Changing the setting takes three steps:

1. Open the Claude Console.
2. Go to `platform.claude.com/data-controls/compliance`.
3. Use the **Compliance API** toggle.